Running a sandboxed command from TypeScript code, instead of through the `srt` CLI, takes three steps in the Anthropic Sandbox Runtime: start the proxy servers with a config, wrap the command, then spawn the wrapped string. Explicit cleanup afterwards can be skipped because it happens on its own when the process exits. The config has the type `SandboxRuntimeConfig`, and the calls belong to `SandboxManager`; both are imported from `@anthropic-ai/sandbox-runtime`.

```typescript
await SandboxManager.initialize(config)

const sandboxedCommand = await SandboxManager.wrapWithSandbox(
  'curl https://example.com',
)
const child = spawn(sandboxedCommand, { shell: true, stdio: 'inherit' })

child.on('exit', async code => {
  console.log(`Command exited with code ${code}`)
  await SandboxManager.reset() // optional
})
```